**During /close-month, what kinds of things get flagged, and what am I supposed to do with them?**

In the `/close-month` workflow of the Claude for Small Business plugin, Claude flags items that need a second look: uncategorized transactions, likely duplicates and expenses that have no receipt. Sorting those flags is your step. You tell Claude what each one is in ordinary words, for example "the Coastline charge is packaging, cost of goods", and Claude updates the reconciliation spreadsheet to match. After that step, Claude writes the close packet, which is that spreadsheet plus a one-page summary for your accountant.